Several times a week, a QA specialist types some version of "analyze this for performance problems" and has to recall the wording that worked last time. Claude Code's custom slash commands solve this, as Anthropic's CLAUDE.md guide (November 25, 2025) describes. A custom command is a prompt saved as a markdown file in the `.claude/commands/` directory, and the file name becomes the command name:

```
.claude/commands/performance-optimization.md
/performance-optimization
```

With that file in place, `/performance-optimization` is available in any conversation. Commands accept arguments through `$ARGUMENTS` or numbered placeholders like `$1` and `$2`, so he can pass in specific files or parameters. The guide adds that he can ask Claude to create the command file for him.